**I assumed `rbac_group_status` in the Claude Code managed settings list was a simple active/deleted string. Why am I seeing an object that says "unknown"?**

It is an object, and it has three possible values rather than two. In the RBAC Group summaries returned by `GET /v1/organizations/claude_code/managed_settings/rbac_groups`, read `rbac_group_status.type`:

- `active` means the group is still among the organization's RBAC Groups.
- `deleted` means it no longer is.
- `unknown` means this cannot be checked at the moment.

An active group looks like `"rbac_group_status": {"type": "active"}`. A value of `unknown` tells you neither that the group exists nor that it was removed, so handle it as its own case. These summaries come from the Claude Code Managed Settings API, which is in beta for Claude Enterprise organizations only.